Housekeeping supervisors at a hotel chat with Claude about room status. The hosted property service also offers an action that reassigns rooms, and the developer's workaround is a system-prompt line in capitals: never use it.

A switch exists for this. With the MCP connector, a beta Messages API feature for remote Model Context Protocol (MCP) servers, the `mcp_toolset` entry in `tools` has a boolean option called `enabled`. It determines whether a tool is turned on, and its default is `true`, which is why the reassignment tool is on now. Putting `enabled` in `default_config` sets it for every tool on the server. Putting it under a tool's name in `configs` sets it for that tool alone:

```json
{
  "type": "mcp_toolset",
  "mcp_server_name": "hotel-ops",
  "configs": {"reassign_room": {"enabled": false}}
}
```

The server's remaining tools keep the default and stay on.